**Briefing: Anthropic's Claude Enterprise plan announcement**

*What happened.* On September 10, 2024, Anthropic announced the Claude Enterprise plan. Its stated purpose was to help organizations collaborate securely with Claude while drawing on their own internal knowledge.

*What the plan offered at announcement.* Anthropic listed four things:

1. An expanded 500K context window, the context window being the amount of material Claude can take in at once.
2. More usage capacity.
3. A native GitHub integration, so that teams could work on entire codebases with Claude.
4. Enterprise-grade security features, such as single sign-on (SSO), role-based permissions and admin tooling, meant to help protect an organization's data and team.

*Anthropic's data commitment.* The company said that customer data is protected under the plan, and it put the training policy in one sentence: "We do not train Claude on your conversations and content."

*Who was already using Claude.* Anthropic named GitLab and Midjourney as early customers. According to the announcement, these companies had used Claude for Work across a variety of tasks and stages of work, among them brainstorming, streamlining internal processes, creating and translating content, and writing code.

*How to get it.* Anthropic directed organizations that wanted to start on the Claude Enterprise plan to contact its sales team.